To get server-side retries after a policy decline without listing substitute models, a caller of the Claude API's beta Messages API can rely on the fallback configuration that the server defines for the requested model. One condition limits this: where the model has no fallback support, only the requested model runs and its decline stands. The caller selects this behavior by setting `fallbacks` to the string `"default"` in the `/v1/messages` request.